A desktop support technician at an agency installs Claude Desktop on a new laptop, opens it, and finds that it connects to claude.ai, although the agency uses Claude for Government. Nothing is broken: connecting to claude.ai is what a fresh install of Claude Desktop does.

Each device needs a setting that tells the app where to reach Claude for Government. That setting is the bootstrap address, stored as `bootstrapUrl`, and it consists of the Claude for Government host followed by a fixed path:

```text
https://<claude-for-government-host>/gateway-api/user/bootstrap
```

The technician can enter the address in the app's built-in configuration window, or the agency's device management system can push it as a configuration profile. On managed devices, the configuration profile also hides the claude.ai sign-in option.